Preparing a scheduled verification job for a new leaf version in the beta Access Transparency log changes only the binary. The organization passed with `--org`, the file passed with `--state` and the schedule all stay as they were. Until the log starts writing the new version, verification proceeds as it did, since newer releases still rebuild the earlier versions. To get the newest binary, repeat the `go install` line that you first used to install Anthropic's verifier, `axt-verify`.